**Four risks of letting Claude touch files, and their safeguards**

A path could lead outside the intended directory, an edit could turn out wrong, an operation could fail, or a file could be one that shouldn't be read or written. Each case has a safeguard in application code: path validation against directory traversal, a backup created before the change, graceful error handling, and a permissions check. All four matter because the tool in question reaches your local filesystem. Together they form the security measures step of implementing the Claude API text editor tool, `str_replace_based_edit_tool`.